**Do I have to route MCP tool calls myself?**

I've written tool loops before: read the model's call, dispatch it, send the result back. For tools on a Model Context Protocol (MCP) server, is there a shorter path in the Anthropic TypeScript SDK?

**Answer:** There is. List the server's tools, convert them with the beta helper `mcpTools`, and pass them to `anthropic.beta.messages.toolRunner()`. The tool runner delivers the model's inputs to the right tool and returns each result to the model. Note that `mcpTools` takes two arguments, the tool list and the MCP client:

```typescript
import { mcpTools } from "@anthropic-ai/sdk/helpers/beta/mcp";

const anthropic = new Anthropic();

// mcpClient is an already connected MCP Client
const { tools } = await mcpClient.listTools();
const finalMessage = await anthropic.beta.messages.toolRunner({
  model: "claude-opus-5-6",
  max_tokens: 1024,
  messages: [{ role: "user", content: "Use the available tools" }],
  tools: mcpTools(tools, mcpClient)
});
```